An IT administrator for a school district manages several kinds of phone lines on Zoom Phone: teachers' personal lines, the automated greeting at each front office, and the shared line where parents wait for the enrollment team. She wonders whether one script can adjust call behavior for all of them.

According to the phone skill reference in the Zoom Plugin, a partner-built Claude plugin in the anthropics/knowledge-work-plugins repository, the Zoom Phone call handling API supports three kinds of extension target: users, auto receptionists and call queues. Her teachers' lines, front-office greetings and enrollment line correspond to those three. The endpoints address a target by its extension ID, as in this read call:

```
GET /phone/extension/{extensionId}/call_handling/settings
```

One difference matters for her script: the same reference describes the `call_forwarding` subsetting as user-focused.